Two conditions must be met before Claude offers a cease-and-desist letter after an infringement triage: the result has to point toward asserting the right, and the posture in the user's practice profile has to support doing so. The offer directs the user to `/ip-legal:cease-desist` and makes three statements. The triage's flag list will serve as the factual basis, the profile's approval chain will be applied, and the letter stays put until the approver signs off. This handoff is defined in the infringement-triage skill of the ip-legal plugin in Anthropic's claude-for-legal repository.